**Checking who has already approved a pull request**

A Claude Approvals condition can ask whether someone from a given team has approved the current diff, and the fact for this is `pr/approved_by`, as in `"ANY pr/approved_by = acme/security"`. Only accounts with write access appear in it. An author's approval is left out, and so is Claude's. A bot's approval registers only when the list of people on the condition's right side includes that bot. To ask simply whether the list has anyone in it, drop `ANY` and `ALL` and compare with `empty`, using `=` or `!=`.

```yaml
if: "pr/approved_by != empty"
```